# How to Keep Track of Cost and Usage in Claude Code After the October 2026 Releases

1. **Check the version before comparing numbers.** Run `claude --version`. Claude Code 2.1.296 (October 9, 2026) updated its pricing of Sonnet 5.5 cache reads, meaning tokens read from the prompt cache, to $0.10 per million tokens. The earlier figure was $0.20. The update reached `/cost`, the status line, `--max-budget-usd` and the SDK's cost figures.

2. **Redo the arithmetic.** Five million Sonnet 5.5 cache-read tokens were counted as $1.00 at the old rate and count as $0.50 at the new one. The figure belongs to Sonnet 5.5 alone, because cache-read prices differ by model.

3. **Pin the model for workflows.** Version 2.1.296 added the `CLAUDE_CODE_WORKFLOW_SUBAGENT_MODEL` environment variable. Set it when all workflow agents should use a single model. Other subagents are unaffected and stay on their own models.

4. **In Slack, look at the newest reply.** With the 2.1.296 release, Claude in Slack (Claude Tag) began showing its footer of session link, model and cost only on its latest reply in a thread. That release also let members with the Claude Tag Admin permission create, edit and delete workspace and channel memory files on the Activity page's Memory tab.

5. **Read background agent notifications.** From 2.1.299 (October 14, 2026), they said when a usage limit stopped an agent. They also began reporting when an agent is merely waiting on its own background work, or received a message too late for its result.